A founder who handles his own support gets a complaint from a customer who says alerts never show up. He would like to find that customer and see the delivery numbers without leaving his coding session. The OneSignal plugin for Claude Code bundles the OneSignal MCP server, which is Claude's direct connection to OneSignal for this kind of work. Through it, Claude can look up users, check delivery stats and send test messages directly. There is a single sign-in step to expect: the first time Claude uses the OneSignal MCP server, he signs in once through his browser. Because the server comes bundled with the plugin, installing the plugin is how he gets it, alongside the setup, credentials and verify skills.